**Clickable prototypes in Claude Cowork: an overview**

A clickable prototype is an HTML build of a product flow in which the navigation works, so that a reviewer or test participant moves from screen to screen in a browser. Claude Cowork can build one from a team's real design system component library. Claude Academy lists this as a design use case of about 15 minutes, aimed at early concept testing.

The Design plugin for Cowork supports the work. Its scope is design workflows in general: critique, design system management, UX writing, accessibility audits, research synthesis and dev handoff. Two of its skills, each invoked as a slash command, are relevant here:

- `/design-handoff` generates developer handoff specs from a design. It is already structured to read a flow description and a component library and to emit a wired, clickable HTML build.
- `/ux-copy` writes or reviews UX copy, which includes microcopy, error messages, empty states and CTAs.

Installing the plugin is optional. Where an admin manages plugins and the Design plugin is not available yet, a designer skips that step and asks for the prototype with a plain prompt, which works without it.

The effect on a team is clearest once `/design-handoff` has been customized. A customized version carries the team's component map, its data fixtures and the wrapper page that its prototypes sit in, and it can be shared with teammates. Any designer on the team then goes from spec to clickable build in the same way, and concept testing no longer waits for someone who knows how to wire frames by hand.